**Can `--output` on the MCP tunnels setup binary just be a plain path like `/data/tunnel`?**

The flag takes a prefixed value in one of two forms. Use `dir:/path` for a directory, so yours becomes `dir:/data/tunnel`, or `k8s-secret:NAME` for a Kubernetes secret. Both subcommands of the setup component for MCP tunnels on Claude Platform (research preview), `setup init` and `setup renew-cert`, accept the same forms:

```bash
docker compose run --rm setup renew-cert --output dir:/data/tunnel
```

Whether you may omit the flag depends on where the command runs. Inside a Kubernetes pod, the environment is auto-detected and the default is `k8s-secret:mcp-tunnel`. Anywhere else, `--output` is required and must be set explicitly.